Tool use, the capability through which Claude requests that a developer's tool be run, became generally available on May 30, 2024. The Claude 3.5 Sonnet model followed as a separate release and became generally available on June 20, 2024. The two launches did not share a date: tool use arrived first, and the model arrived about three weeks later.